Short on review time, the maintainer of a genealogy tool wants to know which test cases deserve a close read. The tool uses the Claude API to parse old census transcriptions. She has results for a throwaway prototype prompt and for the polished production prompt, which wins almost everywhere. On six cases the prototype wins.

Those six are inverted items: eval cases where a clearly weaker variant outscores a clearly stronger one. A real inversion is possible, but the cause is far more often a bug in the case or in the grader, the code or judge that decides pass or fail. That makes inversions a smoke test for the eval.

She lists every case where the prototype beat production, then reads each one's prompt, expected answer and grading closely before trusting the overall comparison.